**My understanding is that the BrowserStack plugin for Claude only kicks off automated test suites. Correct?**

No, its scope is wider than that. According to its Claude marketplace listing, the BrowserStack plugin executes manual tests as well as automated ones, and execution is only one of four jobs it describes. The others are managing test cases, debugging failures, and getting suggested fixes. In the listing's own words, users can "Manage test cases, execute manual or automated tests, debug failures, and get suggested fixes." Note the wording on that last item: the fixes are described as suggestions.